A developer supporting a lending team wants Claude to complete PDF forms using several helper scripts, and she is unsure how to present the order of work in SKILL.md, the file that holds her skill's instructions.

Nearly this exact case appears in Anthropic's anthropics/financial-services repository. The skill-creator skill's workflow patterns reference uses PDF form filling as its example of a sequential workflow overview, meaning a list of ordered steps that is often helpful to place towards the beginning of SKILL.md:

```markdown
Filling a PDF form involves these steps:

1. Analyze the form (run analyze_form.py)
2. Create field mapping (edit fields.json)
3. Validate mapping (run validate_fields.py)
4. Fill the form (run fill_form.py)
5. Verify output (run verify_output.py)
```

Each of the five steps names, in parentheses, what it uses. Four of them run a script, and step 2 edits `fields.json`. The mapping is validated before filling, and the output is verified last.